"Change of plan" is a button in a school-timetabling app. It's meant to halt the agent and give it new instructions in one click, but it returns a 400 whenever a room booking is waiting on the office.

The app runs on Claude Managed Agents with async tools, the create-time setting `async_tools={"type": "enabled"}` that lets an agent keep working and take messages while calls run. A `user.message` is accepted at `requires_action` in such a session, but some requests still fail there. The button puts a `user.message` and a `user.interrupt` in the same request, and that combination gets a 400, so the two events can't share a request at that point.

The app's error handling should expect two more cases. A `user.define_outcome` sent at `requires_action` gets a 400, and so does a `user.message` sent when the session has reached its budget.